**Reading a combined trace of a Claude SDK tool-runner loop**

OpenTelemetry tracing for the Claude API has two halves, both in beta, so span names and attributes can change between versions. The Claude SDK emits spans inside your process. The Claude API emits spans on Anthropic's side and delivers them to a telemetry destination, an OTLP endpoint registered in the Console. API spans exist on the Claude API only.

Consider a Python handler that opens its own span, `weather_question`, and runs the SDK's tool runner with a local tool `get_weather` and the server tool `web_search`. The handler's span is the root. Its child is the SDK's INTERNAL span `anthropic.messages.tool_runner`, under which each request of the loop appears as a CLIENT span named `anthropic.messages.create`. Each CLIENT span has a SERVER child with the identical name, emitted by the API. Inside the first SERVER span sit three INTERNAL spans: an `anthropic.model_request`, then `anthropic.tool_use web_search`, then a second `anthropic.model_request` that asks for `get_weather`.

The local tool sits elsewhere. The tool runner executes it in your process, so the SDK records it as the INTERNAL span `anthropic.custom_tool_use get_weather`, directly beneath `anthropic.messages.tool_runner` and between the two requests.

Because the request spans share a name, kind or service separates them. CLIENT with your own `service.name` marks the SDK span, and SERVER with `service.name` `claude-platform` marks the API span. The `anthropic.request.id` attribute is equal on both.

The root span is a production habit worth copying. Each request handler, queue message or cron run gets one span of your own, and the SDK call happens inside it, which places SDK and API spans under the operation that caused them.